**Q: Can't I just instruct my cheap Claude model to "ask the advisor whenever you're unsure"?**

That approach has a built-in weakness. In an advisor setup, a cheaper executor model runs the agent loop and consults a frontier Claude model on hard decisions. Asking the executor to recognize the hard cases itself demands the very judgment it is missing, which is the judgment you added the advisor to supply.

Gating the consult well, that is, deciding when the advisor gets called, requires a cheap signal that marks the hard cases. Work out whether your workload has one before you commit to the design. The gate matters because the pairing pays only when the executor actually consults; if consultation falls to almost nothing, the pairing scores below the executor alone.